Claude in Chrome is a browser extension with two uses. It lets a task in Claude, whether on the web or in the Claude desktop app, work in the user's own Chrome. It also opens Claude in Chrome next to the page the user is on. This differs from the desktop app's built-in browser, a panel inside the app whose tabs and history are separate from the user's own browser.